Anyone moving a Claude Managed Agents agent (beta) from the older `coordinator` type to `multiagent_20261001` has to relocate its advisor. Ordinary `agents` entries become `subagents.predefined_agents`, the roster of agents to delegate to, but an advisor, consulted in the middle of a turn, is not a roster entry under the newer type. It gets a separate member of the block, named `advisor` and written `{"type": "enabled", "model": ...}`. None of this applies on Amazon Bedrock, which offers no advisor models and accepts only `coordinator`.